An MCP (Model Context Protocol) server does not have to pick a single client registration method. It MAY offer manual pre-registration, Dynamic Client Registration (DCR, just-in-time registration through an endpoint on the authorization server), URL-based registration, or any mix of them. The URL-based option, where an HTTPS URL serves as the client_id, is called OAuth Client ID Metadata Documents. It was added by SEP-991 (created 2025-07-07), which left the two older approaches as they were. That proposal is now Final and preserved for history; later protocol changes appear only in the current specification and its changelog.